**The `manifest` and `consent` commands**

`/claude-for-msft-365-install:manifest` and `/claude-for-msft-365-install:consent` are slash commands exposed by the `claude-for-msft-365-install` plugin once it is installed. The plugin deploys the Claude for M365 Office add-ins through an LLM gateway, Amazon Bedrock, Vertex AI or Microsoft Foundry. The `manifest` command generates a customized add-in manifest XML. The `consent` command generates the Azure admin-consent URL for the add-in's app registration.